**Q: People keep mentioning "dynamic filtering" for web fetch. What is it, and is there a catch?**

Dynamic filtering lets Claude write and run code that filters fetched content before it reaches the context window. Relevant information is kept and the rest is discarded, which reduces token consumption while maintaining response quality. It comes with `web_fetch_20260209` and later versions of Claude's web fetch tool.

There are two conditions to check. It is available only with Claude 4.6 and later models and Claude Mythos Preview. It also affects Zero Data Retention (ZDR): `web_fetch_20260209` and later versions are not eligible for Legacy ZDR or EFS ZDR by default, precisely because they use dynamic filtering. Setting `"allowed_callers": ["direct"]` on the tool turns the filtering off.